**Why do the 6-minute keep-alive numbers for Claude Sonnet 5.5 rest on two runs when everything else has three?**

Anthropic left out run 3 because its keep-alive requests, the small calls that refresh the 5-minute prompt cache during a pause, did not all succeed. Of that session's 39 keep-alive requests, 2 timed out, and the cache expired before those two turns. The session ended up writing 214,000 tokens to the cache, where runs 1 and 2 wrote 80,000 to 85,000, and it cost 38% more than the 1-hour session in the same run.

The reported 6-minute figures therefore describe sessions without those failures. The excluded run shows what a couple of timeouts can add to a bill.